**Does Anthropic's financial services repo have anything for planning what happens after we close on a company?**

Yes. The private-equity vertical plugin in Anthropic's GitHub repository anthropics/financial-services includes a skill named `value-creation-plan`. It structures post-acquisition value creation plans by mapping revenue, cost and operational levers to an EBITDA bridge, which is the walk from a company's current EBITDA (earnings before interest, taxes, depreciation and amortization) to its target EBITDA. The plan also includes 100-day priorities, KPI (key performance indicator) targets and accountability frameworks. The skill's description names three situations for using it: planning post-close execution, preparing operating partner materials, and building a board-ready value creation roadmap.